**What part of my chat does Auto read to choose a model, and does deleting the chat erase that?**

Auto, the beta model router for Enterprise plan organizations in unified Claude, has a Claude model read up to 2,000 characters of your first message, along with the types of any files you attached. If the opener is only a greeting or plain chat, the next message gets the same treatment, up to the third message.

Deleting the chat doesn't remove these requests. Anthropic keeps each one, with account and tool details and its answer, for 28 days, even if the chat is deleted or your retention period ends sooner. Safety flags, legal holds, or your agreement with Anthropic can extend that.